One block finishing does not mean that a streamed Claude API response is over. With extended thinking on Claude Sonnet 5.5, a thinking block can close while the text block holding the answer is still to come. Code that needs the end of a single block (thinking, redacted thinking or text) watches for `content_block_stop`. Code that needs the end of the whole message watches for `message_stop`. In the Anthropic Python SDK, both names appear in `event.type` on events from `client.messages.stream`.

```python
finished_blocks = 0
for event in stream:
    if event.type == "content_block_stop":
        finished_blocks += 1
    elif event.type == "message_stop":
        print(f"Message complete after {finished_blocks} blocks")
```